Marcus runs IT for a school district and is writing a small internal app to browse, create, edit and clean up the templates he uses when provisioning phones. He wants the complete set of permissions up front.

The Zoom plugin for Claude includes `granular-scopes.md`, a table of the granular OAuth scopes, or per-endpoint permission strings, for Zoom APIs. For Zoom Phone's Provision Templates endpoints it gives five scopes:

```
phone:read:list_provision_templates   (List provision templates)
phone:read:provision_template         (Get a provision template)
phone:write:provision_template        (Add a provision template)
phone:update:provision_template       (Update a provision template)
phone:delete:provision_template       (Delete a provision template)
```

None of these is listed on its own. Each must end in `:admin` or `:master`, for example `phone:write:provision_template:admin`. Marcus should also note that listing uses the plural `list_provision_templates`, while fetching one template uses the singular `provision_template`.